"Standalone" describes a Claude Console organization that has no parent organization above it. Such an organization cannot create a Compliance Access Key (`sk-ant-api01-...`), so any Claude Compliance API error fix that calls for one does not apply. The Activity Feed remains available: a standalone organization can query it with a Console Admin API key that was created while the Compliance API was enabled.